A freelance illustrator named Tomasz is about to subscribe to an online invoicing tool. The discount codes he pasted in from random websites were all rejected at checkout, and he would like Claude to help him locate one that is genuine.

The Dealpuffin plugin in the Claude marketplace is aimed at this task. According to its listing, Dealpuffin helps Claude find and claim real SaaS promo codes, meaning discount codes for software as a service. That the codes are real is the listing's own claim.

The listing says the work happens through two parts: the Dealpuffin skill and a remote MCP (Model Context Protocol) server, which supplies the tools Claude calls. Those tools include `search_offers` and `reveal_offer`. Tomasz can get the plugin through the "Add to Claude" link on its marketplace page.